**Q: For years I've spliced a temporary note into the prompt and pulled it out on the next call. Since switching to Claude Fable 5.2, reasoning disappears. What replaced that trick?**

Removing the note is an edit, and preserved thinking, the Claude API's check of each `thinking` block against earlier history, invalidates reasoning after it. Keep the reminder in the history instead. With beta `mid-conversation-system-clear-at-2026-08-21`, append a turn-scoped system message after the `tool_result` message it applies to:

```json
{"role": "system", "clear_at": "next_user_message", "content": "Run the tests before editing another file."}
```

The next user message clears it, but you keep sending it unchanged, along with all earlier copies. One model-specific warning applies: on Sonnet 5.5, don't send a reminder after every tool result, in any form.